**Q: I keep hearing about Claude Code links that open a session. Where do people actually use them?**

Those are deep links: `claude-cli://` URLs that open Claude Code in a new terminal window, optionally with a working directory and a pre-filled prompt. Two uses are common. The first is a Markdown link in a document such as an incident runbook, where a reader clicks to start. The second is a command in a shell script, alias or automation, where you pass the URL to the operating system's URL-opening command and nobody has to click a link.

Both need the `claude-cli://` handler registered on the machine, and a document link also needs a platform that allows custom URL schemes. Either way, the prompt is filled in but not sent until you press Enter.